A 400 error that appears right after a Haiku upgrade on the Claude API has three known causes to check. The request may still set `budget_tokens`, it may prefill the assistant turn, or it may pass a sampling parameter with a non-default value. Under API version `2026-10-21`, the value does not matter, because every sampling value is refused. All three are breaking changes in the move from Claude Haiku 4.5 to Claude Haiku 5.5.